Asking about machine telemetry, production data or operational KPIs (key performance indicators) in natural language is one task that Claude can take on with a marketplace connector for industrial data. The same connector lets a user look through industrial projects, IoT devices and connected machines, run queries on project databases, look into anomalies and find operational issues. Its name is IronFlock.